**Comparison: two ways to stop a flagged agent**

An agent on a self-hosted Claude Managed Agents server can be stopped in two ways once risk detection, the daily review of agent sessions by Claude, has flagged it. The server can pause it automatically, or you can pause it by hand. Either way, a pause stops the sessions that the agent is running.

| | Automatic pause | Pausing it yourself |
|---|---|---|
| Who acts | Your server, using Claude's findings | You |
| Precondition | Automatic pause is turned on | You decide the flagged agent should stop |
| Trigger | A check finds three or more high-risk sessions in 24 hours | Your reading of the findings |

A high-risk session is one in which the agent did something risky, found a way to do it, or attempted to. These sessions drive both automated responses: the email sent when a daily check finds new ones, and the automatic pause.

*When a manual pause fits.* Two high-risk sessions in 24 hours fall short of the automatic threshold, and with the setting off no count triggers a pause. If the evidence is serious enough, pause the agent yourself.

*When automatic pause fits.* It suits an agent that keeps taking risky actions. Plan for recovery, because the agent does not come back on a timer. An administrator has to resume it.

*The order to adopt them.* The recommended practice is to read findings before enabling automatic pause, since an interruption to running sessions is the cost of every pause. Seeing what gets flagged for your agents lets you weigh that cost. The other two best practices support the same preparation: set up email so that high-risk sessions and pauses reach you, and turn risk detection on for all agents so that later agents are reviewed too.